Stage managers at a theater-lighting vendor want to ask the cue-programming assistant questions while it compiles a full show, a job that takes minutes. The vendor's developer works on Claude Platform on AWS and must pick a model before building.

Async tools in Claude Managed Agents suit the job. A script waits on the slow tool, and the agent keeps answering messages. The feature is in beta on AWS, with these models:

- Claude Haiku 5.5
- Claude Sonnet 5, 5.5, or 5.6
- Claude Opus 4.8, 5, 5.5, or 5.6
- Claude Fable 5, 5.1, or 5.2

No Claude Mythos model is listed there. After choosing one, the developer sends the beta header `managed-agents-2026-04-01` and creates the session with `async_tools` set to `{"type": "enabled"}`. If the tool calls were all short, a session without async tools would be simpler.